**Refusing unknown hosts without a prompt**

Ingrid's agent works overnight with nobody watching. When one of its confined shell commands reaches for a host that isn't on her approved list, she wants a flat refusal and no question. She put the switch in the project's settings and nothing changed.

The switch is `strictAllowlist`, a field of `SandboxNetworkConfig`, the sandbox network configuration in the TypeScript Agent SDK. It denies sandboxed commands access to hosts outside the network allowlist instead of prompting. It defaults to `false` and requires Claude Code v2.1.219 or later. It is only honored from user, managed, or CLI `--settings` settings, and project settings are ignored, which explains what Ingrid saw. She needs to set it to `true` in one of the honored places. In-process tools such as WebFetch aren't gated by it.